**Does a Claude Code idle-notice subscription last forever? My other session may never finish.**

No, it expires after 12 hours. When Claude subscribes with the `SendMessage` tool's `notify_when_idle` input, it is asking another of your sessions on the same machine for one notice the next time that session goes idle or exits. If 12 hours pass without that notice, Claude Code drops the subscription and informs Claude, so Claude stops waiting. One way to reach this limit is a watched session whose inbound controls are set to `refuse`: it discards the request without answering, and the subscription runs out. Idle notices require Claude Code v2.1.236 or later in both sessions.